A developer building a grant-writing assistant wants an agent that produces Word documents and follows his nonprofit's uploaded style guide. In his draft config he typed the style guide's readable title as its identifier, and he isn't sure how to mark which capability comes from Anthropic.

In Claude Managed Agents (beta), each entry in the agent's `skills` array answers both questions. `type` is `anthropic` for pre-built skills or `custom` for skills authored in the workspace. `skill_id` identifies the skill: a short name such as `xlsx` or `docx` for Anthropic skills, or the `skill_*` ID returned at creation for custom ones. His title must be replaced with that ID.

```python
skills=[
    {"type": "anthropic", "skill_id": "docx"},
    {"type": "custom", "skill_id": "skill_01AbCdEfGhIjKlMnOpQrStUv"},
]
```

This is the Python form. The identifier field is `skillId` in Java, `skillID` in PHP, and `SkillID` in C# and Go.